**Three tests for classifying Claude Enterprise data under CMEK**

An organization with a customer-managed encryption key (CMEK) on Claude Enterprise holds some data under its own key and some under Anthropic's. These three tests sort several common items, though they don't settle every case.

**When was it written?** Data from before your key takes effect is encrypted with Anthropic's key. Search indexes built earlier remain there until the content is updated or deleted, and revoking your key leaves them unlocked. Because a key takes effect up to a day after you add it, the dividing line can fall later than the moment of setup.

**Is it tied to the user's account?** Names, email addresses, profile pictures, and device names are under Anthropic's key. Cowork **Global instructions** and the **Instructions for Claude** section of Personal preferences are too; a user sets them at the account level, and they're shared across every organization the user belongs to.

**Is it artifact content in a conversation or the Artifacts tab?** If it was written after the key took effect, your key encrypts it. The covered types are Claude Design, Claude Slides, Claude Docs, Claude Data, Claude Motion, Claude Sheets, Claude Whiteboards, and design systems, which are in beta. Such artifacts can be shared with others in your organization, and public sharing isn't available.

Landing under Anthropic's key doesn't make a feature unavailable. Features that store such data keep working in a CMEK organization, apart from the retired standalone Claude Design app, and some of them can be switched off in **Settings**.